A request in a multi-turn coding run carries two kinds of prompt tokens: earlier prompt and new material. When Anthropic priced Claude runs on its SWE-bench Pro subset, it treated the first kind as cache reads and the second as 5-minute cache writes, which is the way a customer's organization is metered. The runs' usage records supplied the numbers, and a customer ledger served as the check. One model's costs should be read as estimates: for Claude Fable 5.2, the split was computed on per-attempt token totals and not request by request.